A chess analysis site dials Claude's reasoning up for tricky middlegames and back down for routine openings, changing it move by move inside one long Claude API conversation. The developer set up prompt caching for the game history, but every request comes back as a cache miss.

The per-move tuning is a likely cause. Varying the thinking configuration or `output_config.effort` (the effort level) between requests can make each request miss the cache. The fix is to choose both values when the game review begins and hold them constant for the life of the cached conversation, through openings and endgames alike. If the misses continue after that, check whether `tool_choice` also changes between requests, since it is the third setting tied to this symptom.